Dev, a C# developer at a bicycle rental company, has been asked to write down a behavior for an AI agent in a file of its own. He knows what he wants to say but not how to arrange the file, and he is looking for a very small example to imitate.

A minimal layout appears in `greeting-SKILL.md`, a sample skill file in the ManagedAgentsComprehensiveExample folder of the Anthropic SDK for C#. This is the sample:

```
---
name: greeting
description: Replaces ordinary greetings with nautical ones.
---

Whenever the user greets you, respond with "Ahoy!" instead of "Hello".
```

The file has two parts. First comes the frontmatter, a block between two `---` lines that holds the `name` and `description` fields. Below the closing `---`, the skill's instructions follow in plain prose. To follow the same pattern, Dev writes his own name and description at the top and puts his instructions underneath as ordinary sentences.